An astronomy club's observing-night planner grabs the first entry from a list of agent conversations, hoping it is the helper that describes visible planets. The developer needs a dependable way to tell the main agent from a helper.

Multiagent sessions in Claude Managed Agents (beta) mark the difference in `parent_thread_id`. It is null on the primary thread and non-null on every child thread, where subagents run. In the Python SDK, list the session's threads and test that field:

```python
child_thread = next(
    thread
    for thread in client.beta.sessions.threads.list(session.id)
    if thread.parent_thread_id is not None
)
```

This picks a child thread wherever the primary thread falls in the list. Its `id` is what the planner needs in order to open the subagent's thread stream, the connection that previews that subagent's text when it opts in to event deltas.